**Yes-or-no prompts in Claude Code's screen reader mode**

Yes-or-no prompts change form in screen reader mode, Claude Code's opt-in plain-text interface for screen readers such as VoiceOver and NVDA. Rather than showing a two-option menu, Claude Code asks for a typed answer. Enter `y` or `n` and press Enter. The full words `yes` and `no` are accepted as well.